Grace publishes her team's review procedure from a Model Context Protocol (MCP) server. When describing its files to clients, she lists only the main instruction file and omits the checklist it refers to, reasoning that the checklist is secondary.

The MCP Skills extension (`io.modelcontextprotocol/skills`) does not allow that. A skill's file manifest, given in the `resources` field of its entry, MUST include `SKILL.md` and every supporting file, each with its URI, SHA-256 digest and byte size. In protocol revision `2026-07-28` or later, a two-file manifest looks like this:

```json
"resources": [
  {
    "uri": "skill://code-review/SKILL.md",
    "digest": "sha256:d2489d6c182e8df9c178563ff9f2eac7998a0c1bb1278c52a7fd5306e4259160",
    "size": 149
  },
  {
    "uri": "skill://code-review/references/checklist.md",
    "digest": "sha256:dbab2de7bf7db9cc95cb6ce681c3690b26184db39f75b958a0287ca6d9e24e20",
    "size": 65
  }
]
```

Grace adds the checklist with its `uri`, its `digest` written as `sha256:` followed by the hex value, and its `size` in bytes. For generated content, `resources` is `"dynamic"` instead of a manifest.